Customer-controlled storage for retained prompts and responses is what Enterprise Frontier Safeguards (EFS) provides, and the way to configure it depends on where Claude is served. If an EFS page written for Claude Platform explains how to set up storage, a platform on Amazon Bedrock (a company serving Claude to its own end customers) substitutes the AWS procedure. That procedure includes recording the key's ARN, the bucket's ARN and the ID of the account that owns the bucket on each end customer's Bedrock project, using `aws bedrock put-project-data-retention-storage`.